To win credibility with scientists who doubt AI, a leader can admit that past technology has disappointed and can promise to retire applications that fail to deliver. The leader can also measure real effects on scientific workflows beyond technical metrics, open clear channels for scientists to give feedback and shape the rollout, and state plainly that AI enhances scientific judgment rather than replacing it. These five actions make up the direct response to scientific skepticism advised in Anthropic's Enterprise AI Transformation Guide for Life Sciences.